**I maintain a small MCP server, and I've been digging through HTTP headers for a parent span ID from Claude. Am I looking in the wrong place?**

Look inside the MCP request itself. The Claude API puts a W3C `traceparent` (the standard trace context value that identifies a parent span) in `params._meta` of requests such as `tools/call`. In a `tools/call` request, that value references the MCP client span, so use it as the parent of your server's spans and they nest under the API's spans.

The value is sent under either of two conditions: your request to the Claude API carried a `traceparent` header, or an OpenTelemetry destination (the OTLP endpoint you registered for API spans) receives that request's spans.